`organization` mode is one of two modes named in the beta Claude Code Managed Settings API for Claude Enterprise organizations, the other being `rbac_groups` mode. While an organization is in `organization` mode, a call to `POST /v1/organizations/claude_code/managed_settings/rbac_groups/{rbac_group_id}` writes an RBAC Group's Claude Code managed settings without changing the settings of any member. That holds until the organization switches to `rbac_groups` mode.